**Handling a missing nested object during canonicalization**

Many access events from the Claude Compliance API's Activity Feed arrive with no resource object. In the beta Access Transparency transparency log, the leaf (log entry) for such an event holds a single `null`, never an object filled with `null` members:

```
"resource_details":null
```

An object served as `null` is treated identically. An object that is present gets its full key set and nothing more, with `parent` (beside `type` and `id`) or `email_address` (beside `type`) fixed at `null`. These rules govern both nested leaf fields, `resource_details` and `actor`.